An HTML page from the Claude for Manufacturing plugin can turn dark by two routes. The first is the media query `@media (prefers-color-scheme: dark)`, whose selector `:root:not([data-theme="light"])` leaves out pages marked as light. The second is the selector `:root[data-theme="dark"]`, which matches a page marked as dark. Either way the tokens take values such as `--ink: #E8EAEC` for text, `--paper: #15181B` for the background and `--accent: #6BA8D4` for the accent. Both declarations belong to the dark palette in the plugin's artifact style guide, `shared/artifact-style.md`.